Tool calls can still be unanswered when a C# client comes back to an unfinished Claude Managed Agents session (beta), and a new stream carries only later events. To find the pending calls, the client looks at the entire event history, answers the ones that are waiting, and only then turns to the stream. While reading the stream it ignores events it has dealt with already, comparing by event ID. The history for this work comes from `List` on `client.Beta.Sessions.Events`, read with `Paginate()`.